**Q: Installed a plugin with a remote MCP server. Nothing happens in claude.ai chat. Missing step?**

Yes: you need to connect it. A remote MCP server in a Claude plugin is one of type `http` or `sse` with a fixed URL. In chat, installing the plugin only lists that server under **Connectors** on the plugin's page, and it starts working once you add or connect it there.

Cowork, meaning Cowork tasks in the Claude desktop app, loads the server, and you connect it in the same place, under **Connectors** on the plugin's page. Claude Code, which covers the terminal, the IDE extensions, and the desktop app's Code tab, loads the remote server as well.